# Who does what before Claude Desktop switches to Claude Enterprise

Preparing to move Claude Desktop from a cloud provider to Claude Enterprise splits into admin work and user work. This responsibility list separates the two.

## Admin tasks

* **Replace security controls.** Find substitutes for the cloud provider controls that stop applying in Claude Enterprise.
* **Review folders.** If `allowedWorkspaceFolders` is set, check the list before the configuration change, because it limits which folders the migration brings.
* **Enable memory for the organization.** For tasks to draw on each user's memory, turn on **Memory** and **Chat and Cowork unified** under **Organization settings > Capabilities**. Expect more than memory from the second setting: local projects move to each user's Claude account, and scheduled tasks in the Claude tab can move to the cloud.
* **Find out whether skill scanning is locked.** When **Skill and plugin security scanning** is locked off for a non-HIPAA reason, such as customer-managed encryption keys or zero data retention, plugins and plugin marketplaces migrate but skills don't. Tell users in advance.

## User tasks

* **Turn on personal memory.** Each user does this individually. Where Anthropic has enabled the migration of memory for the organization, it has to be on before the first launch of Claude Enterprise, so anyone without it should switch it on at claude.ai in a browser. Projects can start moving to the account within minutes, and one that moves with memory off goes without its memory.
* **Export designs and slide decks.** When the whole organization is moving to Claude Enterprise, save the needed ones to files before the configuration change.
* **Upload skills by hand if scanning is locked off.** **Settings > Privacy > Import** won't list them, so use **Customize > Skills**.